The Airtable plugin is an entry in the Claude plugin marketplace on claude.com. Its listing says the plugin "makes Claude fluent in Airtable" and names three areas that this fluency covers. The first is creating bases and schema, the second is working with records, and the third is sharing UI for collaboration. Airtable itself is presented in the listing as a database and operations layer for agents.